Omar is defining data types for a service that stores his company's Claude organizations. His first draft assumes that the reply is a bare list, and the parser fails on the first real response.

The Compliance API's `GET /v1/compliance/organizations` endpoint returns an object with three top-level fields. `data` is the array of organization objects. `has_more` is a boolean that says whether more records exist beyond the current result set. `next_page` is an optional string or null that holds the token for the next page.

```json
{
  "data": [
    {
      "created_at": "2025-03-12T18:22:41.123456+00:00",
      "name": "Acme Corp",
      "uuid": "a1b2c3d4-e5f6-4789-a012-3456789abcde",
      "organization_type": "claude_enterprise"
    }
  ],
  "has_more": true,
  "next_page": "cGFnZV90b2tlbl9leGFtcGxlXzE3MzQ1Njc4OTA="
}
```

Omar's types should read organizations from `data` and allow `next_page` to be missing or null.